**Q: Suspicious email claiming to be from Anthropic. Where do I go for help?**

Go to the Claude Help Center and open the "How to Get Support" guide. Anthropic points people who are concerned about an email they received to that guide, which lays out the options for further assistance.

Two details are useful while you sort it out. First, every marketing email from Anthropic comes from an address ending in anthropic.com or claude.com, so if the message is promotional you can compare the sender against those endings. Second, don't try to raise the concern by writing to one of Anthropic's official marketing addresses: they are outbound only and have unmonitored inboxes.